**`connection_id`: the revocation retry with no deadline**

`connection_id` can be retried at any time after a `503` from the Claude Platform OAuth (beta) revocation endpoint. `user_profile_id` should be retried within a day. Past that day, a `user_profile_id` retry still ends active connections, but it doesn't revoke what's left of the connections that the failed request ended, such as their OAuth tokens. Sending each stored `connection_id` revokes those remains.